A customer-run agent proxy obtains short-lived proxy tokens by trading in an agent proxy key, which an administrator mints for a self-hosted Claude Code runner pool. That key has no ability to register runners. Minting one produces an entry in the Compliance API activity feed, though the key's value is never recorded there. The entry's type is `claude_code_runner_pool_proxy_key_minted`.